**Q: Python beginner here. I have a Slack workspace ID starting with `T`. How do I print every Claude Tag channel in it?**

Pass Slack's own workspace ID as `slack_workspace_id` and loop over the result. The Claude Tag API is in beta and limited to Claude Enterprise organizations.

```python
client = anthropic.Anthropic()

channels = client.beta.organization.claude_tag.slack_channels.list(
    slack_workspace_id="T01ABCD2EFG"
)

# Automatically fetches more pages as needed.
for channel in channels:
    print(f"{channel.id}: {channel.slack.channel_id}")
```

The Python SDK's loop fetches more pages as needed. Each line shows the ID that the API issues, followed by Slack's own channel ID. If you add `slack_channel_id` to the call, it stops being a paged list and looks up one channel: the cursor and any valid limit are ignored, and the response has no cursor.